**Reading a Claude Tag Bundle's repository lists in one call**

To see the listed GitHub repositories that a Claude Tag Bundle can write to and those it can only read, one unpaginated request is enough. Writable repositories come back in `repositories` and never show up a second time in `read_only_repositories`, which holds the read-only entries. Both lists arrive ordered by Unicode code point, with letter case ignored. The request that returns them is Get Bundle Repositories, part of the beta Claude Tag API, which only Claude Enterprise organizations can use.